An organization that wants the Claude API to export spans to an OpenTelemetry destination first has to register that destination. Registration is the job of the "Create a Telemetry Destination" operation, one of the beta Telemetry Destinations endpoints. The request uses the POST method on the collection path, with no destination ID in the URL:

```
POST /v1/organizations/telemetry_destinations
```